# Reference: managing Zoom BYOS storage locations in the portal and by API

A storage location tells the Zoom Video SDK where to write cloud recordings under Bring Your Own Storage (BYOS), the feature that saves them directly to a customer's Amazon S3 bucket. The BYOS guide in the Zoom plugin for Claude describes two ways to manage locations.

## In the web portal

BYOS is switched on in the Developer account web portal. The setting is under Account Settings → General → Communications Content Storage Location, where Bring Your Own Storage is toggled on. A location is then added by clicking Manage Storage and then Add Storage.

Several locations can be added, but just one of them serves as the default at any time. The ellipsis menu changes which one that is. The portal does not let the sole remaining location be deleted; a second one has to be added first.

## Through the BYOS Storage APIs

The Video SDK BYOS Storage APIs cover the same objects with four endpoints:

| Task | Endpoint |
|---|---|
| List storage locations | `GET /v2/videosdk/byos/storage` |
| Add a storage location | `POST /v2/videosdk/byos/storage` |
| Update a storage location | `PATCH /v2/videosdk/byos/storage/{storageId}` |
| Delete a storage location | `DELETE /v2/videosdk/byos/storage/{storageId}` |

Listing and adding use the collection path, while updating and deleting address a single location by its `storageId`.